Base64 encoding carries a recurring cost in multi-turn Claude conversations and agentic workflows. Every request resends the full conversation history, so the full bytes of each base64 image are in the payload on every turn, which can significantly increase request size and latency as the exchange grows. Referencing images by a Files API `file_id` keeps payloads small however many accumulate. That remedy is unavailable on the base64-only platforms, Amazon Bedrock and Claude Models on Google Cloud (Google managed).